# How to trim the cost of a newsroom assistant (Claude API, Python SDK)

Consider a tool with three jobs: it helps editors revise articles against a long style guide, it produces digests of thousands of wire stories, and it tags reader comments as positive or negative. Two adjustments lower its bill.

## Step 1: Match each job to a model

Start from Opus (`claude-opus-5-6`), the default for most tasks, and leave the editing help there. The digests are a high-volume production workload, which is the case for Sonnet (`claude-sonnet-5-6`). Haiku (`claude-haiku-5-5`) is reserved for tasks that are simple and speed-critical, and comment tagging fits that description.

The tagging call can also ask for low effort through `output_config`:

```python
tag = client.messages.create(
    model="claude-haiku-5-5",
    max_tokens=1024,
    output_config={"effort": "low"},
    messages=[{"role": "user", "content": f"Classify this as positive or negative: {comment}"}]
)
```

## Step 2: Cache the style guide

Every editing request carries the same style guide, about 50KB of text, in `system`. Prompt caching exists for context that is resent like this. The least work is automatic caching, which needs a single top-level argument and caches the last cacheable block:

```python
edit = client.messages.create(
    model="claude-opus-5-6",
    max_tokens=16000,
    cache_control={"type": "ephemeral"},
    system=style_guide_text,
    messages=[{"role": "user", "content": "Summarize the key points"}]
)
```

Note the position of `cache_control`: it sits next to `model`, `max_tokens`, `system` and `messages`.

## What to expect on the bill

The first request is charged at full cost. Savings begin with later requests, and they apply only to the cached portion of the prompt. The price of a cache read differs by model, so look up the rate for the model in use when forecasting.